A small architecture studio in Lisbon wants to put its staff on a shared Claude subscription, and the office manager has copied dollar figures from an English-language help page into her budget sheet. Those numbers may not match her invoice. The Claude Team plan prices shown in the Claude Help Center's billing explanation are for US customers, and they exclude applicable taxes. Pricing, currency, and the handling of tax all vary by region, so a studio in Portugal cannot assume that the US dollar amounts apply to it.

To get the right figure, she should visit claude.ai/upgrade, which shows current pricing for her location. A US customer can use the published dollar prices as a starting point but still needs to allow for applicable taxes, because those prices leave them out.